A brewery group's setup script crashed halfway through configuring Claude in Slack. The developer wants to run it again from the top but isn't sure what the finished steps will do the second time.

With the Claude Tag API (beta, Claude Enterprise organizations only), a repeated change leaves the resource as the first request left it. Only the status code varies:

| Repeated step | Response |
| --- | --- |
| Attach a Bundle | `200` with the existing Bundle target |
| Add the same credential | `409`, `credential_already_exists` |
| Add the same domain entry | `409`, `domain_already_exists` |
| `DELETE` | `404`, already gone |

Neither `409` case adds a duplicate, so the rerun can count these responses as completed steps. The exception is creating a Bundle, the resource that holds those credentials and domain entries. Repeating that request makes a second Bundle, so the script should list Bundles before resending it.